Stalls of several seconds in the host's file I/O can occur on Windows when a number of sandboxed commands are running at the same time. The README of the Anthropic Sandbox Runtime (srt), a tool for OS-level filesystem and network restrictions, records this as a known limitation of one backend: the experimental MXC backend, which is enabled by setting `windows.backend` to `'mxc'`.